Camera mode in the Zoom Apps Layers API overlays content on one user's camera video, but that content is not private to the user. All participants see it, and they see it on the feed of the user who is running the app. Immersive mode content also reaches all participants, as part of the entire meeting view that this mode controls. The Zoom plugin's camera mode example states the camera case as "All see it on this user's feed."